For a museum's exhibit-research agent, Dmitri generates Terraform from a spreadsheet of tools whose links should be ignored. This month the spreadsheet is empty, and his generator produces an empty exclusion list. That list is rejected. In the Anthropic Terraform provider's `anthropic_beta_bedrock_agent` resource (a Managed Agents agent on Amazon Bedrock), `except.tools` under `web_fetch.url_sources.client_tool_results` or `server_tool_results` names the tools whose results do not contribute URLs for `web_fetch` to fetch. The list must hold between 1 and 128 entries, and no two entries may share a name. To leave out no tool's results, the choice is "all". Dmitri changes the generator to emit this when nothing is excluded:

```terraform
client_tool_results = { all = {} }
```

With at least one excluded custom tool, it emits the list:

```terraform
client_tool_results = {
  except = { tools = [{ name = "archive_notes" }] }
}
```